# Worked example: a Claude Code plugin that keeps loading after being disabled

Dana wants a plugin off and sets it to `false` under `enabledPlugins`, the Claude Code setting that maps plugin ids to on or off. She edits her user settings, `~/.claude/settings.json` (`<plugin-id>` stands for the plugin's id):

```json
{ "enabledPlugins": { "<plugin-id>": false } }
```

In her team's repository the plugin still loads.

**Step 1: read the plugin's row.** Both `claude plugin list` and `/plugin` show:

```
Disabled in ~/.claude/settings.json but still loads — project settings enable it, which overrides your user setting
```

This message means that a `true` in a higher-precedence source is winning. It names that source as `project`, `project, gitignored` (meaning `.claude/settings.local.json`), `cli flag`, or `managed`. Dana's says `project`.

**Step 2: place the files on the ladder.** From lowest precedence to highest, the sources are `--add-dir`, `user`, `project`, `local`, `flag` (the `--settings` value passed at launch), and `managed`. The repository's `.claude/settings.json` is `project`, one rung above her `user` file.

**Step 3: apply the merge rule.** Claude Code resolves each plugin id separately, using the highest source that mentions it.

| Source | Value for this id |
| :- | :- |
| `user` | `false` |
| `project` | `true` |
| `local`, `flag`, `managed` | not mentioned |

The silent sources leave the project's `true` in force.

**Step 4: override from above.** Dana writes the entry to `.claude/settings.local.json`, which outranks the project file and affects only her, in this repository:

```json
{ "enabledPlugins": { "<plugin-id>": false } }
```

Now `local` is the highest source that mentions the id, so the plugin is off on her machine while teammates keep the project's value.